SDK streaming helpers in Anthropic's Python and TypeScript SDKs expose the parsed `input` of a Claude `tool_use` block incrementally, as it streams. On the wire, a Messages API stream delivers that input as `input_json_delta` deltas holding partial JSON strings such as `"{\"location\": \"San Fra"`, which aren't complete JSON. The incremental parsed view is stated for those two SDK languages. Another route is a library such as Pydantic, which can do partial JSON parsing on the strings.